**We store Jira issue keys like PROJ-123 in our database as permanent references. Those never change, correct?**

That belief is mistaken. A Jira issue key such as `PROJ-123` can change if the issue is moved between projects. The numeric issue `id` is the stable identifier. This caution comes from the Jira Cloud endpoint reference in the jira-api skill of Anthropic's claude-tag-plugins repository, which also notes that most REST API endpoints accept either the key or the numeric `id`. Most, not all, is the wording there. For a reference that has to survive a move to another project, store the `id` rather than the key.